Claude 101, the Claude Academy course about Anthropic's AI assistant Claude, is self-paced. A learner can complete the whole course in one sitting or spread it out. Those who take their time are encouraged to let an idea sink in, try it on their own work and ask Claude about it, and then move on once they feel ready.